Omar's console prints a placeholder where he expected to read the stronger model's advice. He assumes the escalation failed and that his agent carried on alone.

In Claude Managed Agents (beta header `managed-agents-2026-04-01`), an advisor's guidance arrives in an `agent.thread_message_received` event. Whether the client can read it is a property of the advisor model, set by Anthropic policy. When output is withheld, the event carries `[{"type": "redacted"}]` blocks instead of text. The Claude Cookbook advisor example, published July 23, 2026, showed this with `claude-opus-5` as the advisor. The delivery was redacted on the stream, yet the working model (configured to default to `claude-sonnet-5-5`) still reported incorporating the feedback into its refunds API design and finished with `stop_reason=end_turn` after one consultation. Omar's Python handler can check for the placeholder:

```python
if any(block.type == "redacted" for block in ev.content):
    print("[redacted advice]")
```